**I bought Claude through Google, so Google answers every ticket, right?**

*We subscribed to Claude Models on Google Cloud (Anthropic managed) and I'm writing our on-call runbook. I put Google Cloud Support down as the only escalation contact.*

Your runbook needs two contacts. Claude Models on Google Cloud (Anthropic managed) is the Claude API run by Anthropic and reached through your Google Cloud project, and support follows that same division. Google Cloud Support (https://cloud.google.com/support) covers your Google Cloud account, access, and billing. Anthropic Support (https://support.claude.com/en/articles/9015913-how-to-get-support) covers Claude itself, including the models, API errors, and rate limits. Have the on-call engineer ask one triage question first: is this about the account, access, or bill, or is it about Claude?